**What travels through the app proxy**

Before a pilot at an architecture studio, the network engineer wants to know what will appear in the proxy logs once staff open Claude Desktop on 3P. Much of it follows the app proxy: the proxy from `egressProxyUrl` or `egressProxyPacUrl` if either managed key is set (Claude Desktop 1.44121.1 or later), and otherwise the one from the OS proxy settings.

He can expect these connections there:

- the app window, in-app sign-in, the connection test and the model list
- Web Fetch in the Claude tab and remote managed MCP servers, because the app makes those connections
- the sandbox download from `downloads.claude.ai`
- telemetry and crash reports to Anthropic, if they are enabled

PAC (proxy auto-configuration) script rules apply per request, so with a script these hosts may reach different proxies or connect directly. Inference requests are a separate case and use a single proxy resolved for the inference endpoint.